The end of a workflow run in Claude Managed Agents (beta) gives the agent that the session runs a turn to read what the run did. A workflow run is the execution of a program that the agent wrote to run many agents and combine their results. After reading, the agent can answer you or start another run. This turn is not guaranteed: in some cases it comes later, and in some it doesn't come.